**New to Go here. My custom tool returns a string, but `Content: "done"` won't compile in my Managed Agents tool result. What type does it want?**

`Content` is a slice of union values, so a bare string doesn't fit. The element type is `anthropic.BetaManagedAgentsUserCustomToolResultEventParamsContentUnion`. To return text, set the element's `OfText` field to a pointer to `anthropic.BetaManagedAgentsTextBlockParam`, and put your string in its `Text` field:

```go
Content: []anthropic.BetaManagedAgentsUserCustomToolResultEventParamsContentUnion{{
    OfText: &anthropic.BetaManagedAgentsTextBlockParam{Text: "All 42 tests passed."},
}},
```

The double braces are Go shorthand for a slice literal holding one struct. This `Content` field belongs to `anthropic.BetaManagedAgentsUserCustomToolResultEventParams`, the Go SDK's beta type for a Claude Managed Agents custom tool result, where it sits beside `CustomToolUseID`, the ID of the `agent.custom_tool_use` event you are answering.